**Strange one: our Activity Feed contains a few events dated before the day we switched on Anthropic's Compliance API. Does that mean history is being backfilled?**

It doesn't. Recording is not retroactive: it starts when the Compliance API is first enabled for your organization, and activity from before that point is not backfilled. Don't expect the rest of that earlier period to show up.

The early entries fit the one exception, Access Transparency events. For an organization enrolled in Access Transparency, those events are recorded even while the Compliance API is off, so the Activity Feed can include some that predate enablement. If your code assumes that no activity is older than the enablement date, relax that assumption for these events.